Twelve tools make up the tool list of one database plugin in the Claude marketplace. Three have names that refer to dashboards: `list_dashboards`, `read_dashboard` and `search_dashboards`. Another three refer to saved queries: `list_saved_queries`, `read_saved_query` and `search_saved_queries`. Schemas and tables appear in `list_schemas`, `list_tables`, `describe_tables` and `suggest_schema_context_update`, while `execute_sql` and `graph_sql_result` have SQL in their names. All twelve belong to Blaze SQL, also written BlazeSQL.